`aws-external-anthropic` is the service name in the SigV4 signing string for the beta Managed Agents Update Session call on Claude Platform on AWS. SigV4 is the AWS scheme for signing requests, and curl receives the string through one option:

```bash
--aws-sigv4 "aws:amz:$AWS_REGION:aws-external-anthropic"
```

The service name is the last of the four colon-separated parts, after the region. The same name opens the hostname that the request goes to, `aws-external-anthropic.$AWS_REGION.api.aws`.